Four tenants share a house that Priyanka manages, and the renewal agreement went out to all of them last week. She cannot remember whose signature is missing, and the owner has asked for the finished paperwork as soon as it exists.

The Lumin plugin for Claude handles this follow-up stage. When Lumin is connected, Claude can check who has and hasn't signed a signature request, so Priyanka can ask in her chat which tenants are still outstanding. Claude can also send reminders to signers, which covers the tenants who have yet to respond. After everyone has signed, Claude can download the signed copy together with its Certificate of Completion. That gives Priyanka both items to pass on to the owner: the signed agreement and the certificate that goes with it.